**Q: Okay, so my ad dashboard shows way more conversions than my CRM shows leads, and it's been bugging me. Why would the platform's count run higher?**

The ad-manager skill in Anthropic's Small Business plugin gives four reasons that ad platforms report more than a CRM (customer relationship management system). The first is view-through conversions, where someone saw the ad, did not click, and bought later. The second is cross-device attribution, which the CRM cannot see. The third is attribution windows, which the skill says are often 7 days after a click and 1 day after a view. The fourth is overlap: when a customer touched several ads, each platform claims the same conversion.